An on-call engineer named Sofia tries to stop a bulk Claude job and gets HTTP 400 back. Her script prints only the status number, so she cannot tell what went wrong.

The script should read the response body. The Claude API's Cancel a Message Batch endpoint, `POST /v1/messages/batches/{message_batch_id}/cancel`, has two specific error codes: `claude_code_key_creator_not_member` and `organization_on_hold`. Both arrive with HTTP status 400, so the status alone cannot tell them apart. The code is the value of `error.details.error_code` in the response body.

Sofia changes her script to print that field whenever the cancel call fails. She also keeps a fallback branch, because this endpoint, like any method of the Claude API, can return the general HTTP errors in addition to those two codes.